**Runner bugs that show up as zeros**

A runner bug is a defect in the script that executes a Claude application against eval inputs, and an impossible zero is one of its symptoms. Three causes are typical: a field-name mismatch, a lookup that failed silently, or a default value that papered over an exception. When a column that should never be zero contains one, the value is handled as a bug to investigate and is not presented as a result.